In a spreadsheet with a single "score" column, a veterinary clinic's developer tracks how well an appointment-booking bot on the Claude API handles test conversations. Row 12 has a zero because the bot picked the wrong vet. Row 13 has a zero because the calendar lookup tool crashed. The two rows look identical.

This is conflation, the central hazard in eval harness design. The harness is the code wrapped around the model call, and conflation happens whenever something the model did not cause lands in the same column as a genuine model result. Infrastructure errors, truncated responses, broken tools and retry delays all qualify.

Once they are mixed in, the eval attributes plumbing behaviour to the model, whether as credit or as blame. The developer's job is to review the harness code so that events like row 13 are recorded distinctly from real answers like row 12.